Compare two runs of the same coding agent. In one, Claude Fable 5.1 delegates to a subagent and waits for the result; in the other, it delegates and turns to a different part of the task. The time savings come from runs of the second kind, while the first kind remains common. This mix explains why the benefit on coding tasks is a lower average completion time, not a speedup in each run, when the lead agent is permitted to keep working while subagents run.